**Q: Can I call the Claude org activity summaries endpoint with no dates? And can I pull 2025?**

No to both. On `GET /v1/organizations/analytics/summaries` (Get Activity Summaries in the Claude API), `starting_date` is a required query parameter, and it can be no earlier than 2026-01-01. That puts 2025 out of range.

The value is a UTC date in YYYY-MM-DD format, for example `starting_date=2026-09-01`. It marks the inclusive start of the range, so that day appears as the first entry in the results. At the recent end, data typically lags by one day, and a too-recent date returns an error naming the latest available day. The endpoint is for Claude Enterprise organizations and needs a `read:analytics` API key.